**Q: I saw a field called `period` on a spend limit increase approval in the Claude API. My guess is that it can be a day, a week or a month. Did I get that right?**

You did. In the Claude API's `IncreaseRequestApproveResponse` object, the approve response for a spend limit increase request, the `period` field has the type `SpendLimitPeriod`. It takes one of three string values:

- `"daily"`
- `"weekly"`
- `"monthly"`

The period is part of what defines a spend limit, which is a cap on metered spend for one scope and period. The field is declared as `period: SpendLimitPeriod`, with no `null` option, unlike `spend_limit` and `spend_summary` in the same object, which can both be `null`.